A managed-agent session with no open Office app has no live Excel workbook to drive, so spreadsheet output takes a different route: a .xlsx file produced headless and written to disk. GL Reconciler, the Claude marketplace plugin for general ledger reconciliation, covers this case with one of its four skills, which is called xlsx-author.